**Q: I got `workspace_member_limit_exceeded` from the Claude API. My understanding is that this cap comes from Anthropic. Is that so?**

Yes, the limit in question is one that Anthropic set for the workspace. The Claude platform Workspaces API returns `workspace_member_limit_exceeded`, with HTTP status 400, when the workspace has reached that member limit.

The error's `details` is a `WorkspaceMemberLimitExceededErrorDetails` object with a single field:

```json
{"error_code": "workspace_member_limit_exceeded"}
```

Because `error_code` is the only field listed for that object, the details identify the kind of failure and have no field for the size of the limit.